**"Added" entries and the checks they must pass**

In Update Bundle Repositories, "added" describes any entry that a read of the Claude Tag Bundle made right now wouldn't return in that same list. Two less obvious cases qualify: replacing `acme/*` with the narrower `acme/api`, and sending a name that only an earlier read returned. Every added entry has to belong to a connected GitHub organization. An entry that names a single repository also needs the GitHub App to reach that repository. The Claude Tag API is in beta, and access is limited to Claude Enterprise organizations.